An architecture firm's proposal-drafting tool lets project leads pick a Claude Opus version from a dropdown. The developer wants to sort the options by how long each is expected to remain and to hide anything that Anthropic no longer recommends.

Six Opus models are Active (fully supported and recommended). On Anthropic-operated platforms, including the Claude API, their tentative retirement dates are not sooner than:

- `claude-opus-5-6`: December 21, 2027
- `claude-opus-5-5`: September 22, 2027
- `claude-opus-5`: July 24, 2027
- `claude-opus-4-8`: May 28, 2027
- `claude-opus-4-7`: April 16, 2027
- `claude-opus-4-6`: February 5, 2027

That order works for the dropdown, with `claude-opus-5-6` at the top and `claude-opus-4-6` at the bottom. The dates are earliest-possible ones and are tentative. `claude-opus-4-5-20251101` belongs among the hidden options because it is Deprecated. Amazon Bedrock and Claude Models on Google Cloud (Google managed) follow their own schedules.